**Task budgets: API, model and header requirements**

Task budgets give Claude an advisory token count for a full agentic loop. They are in beta and are used through the Messages API, with a supported model (Claude Sonnet 5.6, Claude Opus 5.6 and Claude Haiku 5.5 are among them) and the `task-budgets-2026-03-13` beta header. The Python SDK takes the header in `betas`:

```python
client = anthropic.Anthropic()

with client.beta.messages.stream(
    model="claude-sonnet-5-6",
    max_tokens=64000,
    output_config={"task_budget": {"type": "tokens", "total": 64000}},
    messages=[{"role": "user", "content": "Propose a refactor plan."}],
    betas=["task-budgets-2026-03-13"],
) as stream:
    response = stream.get_final_message()
```